**Q: I keep forgetting the allowed values. What can go in `event`, `field` and `operator` in a hookify rule?**

The writing-hookify-rules skill of the hookify plugin (anthropics/claude-plugins-official) lists them all.

`event` says what triggers the rule: `bash` (Bash commands), `file` (file edits), `stop` (completion checks), `prompt` (user input) or `all` (all events).

`field` says what a condition inspects, and it depends on the event. Bash has `command`. File has `file_path`, `new_text`, `old_text` and `content`. Prompt has `user_prompt`.

`operator` says how to match: `regex_match`, `contains`, `equals`, `not_contains`, `starts_with` or `ends_with`.

This frontmatter fragment uses one of each:

```yaml
event: prompt
conditions:
  - field: user_prompt
    operator: contains
    pattern: deploy to production
```